Keycloak users configuring beta workload authorization grants in self-hosted Claude Managed Agents put a single MCP server's full URL, such as `https://mcp.example.com/tickets`, in the `urls` list. An authorization server that requires a client is given a value like `client_id: cma-deployment-1`. Both belong to an entry under `agent_identity.wag.authorization_servers`. Separately, an agent token could be presented as a grant by an MCP server if a token endpoint were listed as a direct audience, so no token endpoint may appear in `agent_identity.direct.audiences`.